Each time a pet-insurance comparison site launches an agent, its setup script also defines a fresh sandbox. Five agents later, there are five nearly identical definitions, and a change to permitted hosts has to be made in all of them.

Claude Managed Agents separates the two pieces. The agent config holds the tools, skills, model and system prompt. The environment config describes the sandbox, and it is reusable across agents. Environments are shared, so the first step for a new agent is to check whether a suitable one exists and create another only if none fits.

Suitability includes networking. If the new agent declares MCP servers, a `limited` environment needs `allow_mcp_servers: true` or every server domain in `allowed_hosts`, or session creation fails with a 400 naming the blocked hosts.